Tax season is over, and the team behind a filing-help service wants to shelve its agent setup until next January. A developer proposes archiving the agent and its environment now and switching them back on in nine months.

That plan fails on Claude Managed Agents. Archiving an agent is permanent, and so is archiving an environment. Once either is archived, new sessions cannot reference it, so January's first attempt to start a session on the old setup would not work, and there would be no way to reverse the archive.

For anything that may be used again, the team should leave the agent and environment unarchived through the off-season. Archiving fits only a setup that is retired for good, after checking that no code still creates sessions with it. Sessions follow a similar rule: `client.beta.sessions.archive(sessionId)`, in the SDK's beta namespace, makes a session read-only with no unarchive.